Multiagent orchestration is a beta capability of Claude Managed Agents in which one agent coordinates with other agents to complete complex work. The coordination takes place within a single session. The agents involved can act in parallel, and each one works with its own isolated context instead of sharing one with the others. Two benefits are tied to this arrangement: it helps improve the quality of the output, and it can also shorten the time needed to finish the task.